An observatory's software group wants Claude Mythos 5.1 to sift telescope logs in Managed Agents, building on its own reasoning from one step to the next. They might upgrade to Claude Mythos 5.2 later. They already hold accounts on AWS, Google Cloud and Microsoft Foundry, and must pick one place to run it.

What they need is preserved thinking, which determines which earlier thinking blocks a model can use. For Claude Mythos 5.2 and Claude Mythos 5.1 in Managed Agents, just two offerings list it: the Claude API and Claude Models on Google Cloud (Anthropic managed). Claude Platform on AWS lists Managed Agents, but for seven models that exclude both Claude Mythos versions. Amazon Bedrock (bedrock-runtime), Claude Models on Google Cloud (Google managed) and Microsoft Foundry (hosted on Anthropic) list both Claude Mythos versions for the Messages API only.